Beatriz, an organic chemist, wanted to swap a methyl group for a fluorine on a compound she was discussing with Claude, and describing the change in words kept causing confusion about which carbon she meant.

Claude Science lets her draw the change. On a computer, she asks Claude for a molecule file, opens it, and selects **Edit** to draw on the structure. When finished she selects **Done**, then **Save**, which has Claude save her edit. The steps differ slightly if she is working in a shared chat with her colleagues. There, selecting **Done** adds her drawing to the message she is writing, and she then asks Claude in that message to save it.